**Q: Two services share one Claude Managed Agents agent. If I tweak the prompt for my service, does version 1 get rewritten under the other team's feet?**

Version 1 stays exactly as it was. In Claude Managed Agents (beta), an agent object is immutable per version, so any update that changes the agent creates a new version and leaves the earlier one unedited. With the PHP SDK (1.0.0 or later), the update and the resulting version look like this:

```php
$updatedAgent = $client->beta->agents->update(
    $agent->id,
    version: $agent->version,
    system: 'You are a helpful coding agent. Always write tests.',
);
echo "New version: {$updatedAgent->version}\n";
```

Read the new version from `$updatedAgent->version`, on the object that the call returns.